**Decision guide: is a repository suited to Claude Security pull request review?**

The Claude Security plugin for Claude Code has offered pull request review in GitHub Actions as a beta since Anthropic's Nov 24, 2026 announcement. These five questions help a maintainer decide whether to turn it on.

**Do you trust every person who can push?** If not, leave it off. Anthropic limits its recommended use to repositories where all such people are trusted. The stated reason is that a pull request's text or code can steer the scan, make the scan run that code, and use the job's credential.

**Is the repository public?** Anthropic warns that in a public repository the results of the review can disclose a live vulnerability. Weigh that exposure before enabling the feature.

**Do contributions arrive from forks?** The default behavior of the plugin's GitHub Action is that its job fails on pull requests from forks. A project that depends on fork contributions would meet that failure regularly.

**Are you counting on scans of Dependabot or draft work?** The sample workflow lets Dependabot pull requests pass unscanned. It treats drafts the same way when they come from a branch of your repository, and that lasts until the draft is marked ready for review.

**Is someone available to handle the fixes?** Reviewing and applying any suggested patch or fix is the user's job, so a person has to own that step.